**Release retrospective: Claude Code 2.1.186 (June 22, 2026)**

Version 2.1.186 replaced two quiet failures with visible or recoverable outcomes and added options for multi-agent and remote work.

**Background subagents stopped auto-denying.** A subagent is an agent that Claude launches for delegated work. Before this release, a background subagent that hit a permission check was denied automatically. The release changed this so that the permission prompt surfaced in the main session. The dialog showed which agent was asking, and pressing Esc denied just that tool.

**Broken skill files stopped failing silently.** A skill's `SKILL.md` begins with YAML frontmatter. When that YAML was malformed, the new handling loaded the skill body with empty metadata. Key spelling also became more flexible, with `display-name`, `default-enabled`, `fallback` and `metadata.*` accepted in kebab-case, snake_case and camelCase.

**A new teammate mode appeared.** The release added the setting `teammateMode: "iterm2"`. It came with a warning for the case where auto mode could not find the `it2` CLI.

**MCP authentication moved to the command line.** Authenticating an MCP (Model Context Protocol) server no longer required the interactive `/mcp` menu, because two commands were added:

```bash
claude mcp login <name>
claude mcp logout <name>
```

For users connected over SSH, `--no-browser` stdin redirect support allowed the login to be completed in that session.

The subagent change gained reach soon afterward, when 2.1.198 (July 1, 2026) made subagents run in the background by default, ending a gradual rollout.